`modelPrefer1mContext` is a setting for third-party (3P) deployments of Claude Desktop, added in v1.28929.0 (2026-08-11), and it defaults to `false`. When it is `true`, a user who has not yet chosen a model starts on the 1M-context variant of the default model. This happens whenever the deployment marks or reports that model as 1M-capable, and auto-discovered models are included. The setting never changes a saved model selection.